**The per-chat toggle for the Microsoft 365 connector**

The Connectors menu in Claude's chat window enables or disables Microsoft 365 for a specific conversation. The steps are:

1. Click the "+" button in the lower left corner of the chat window.
2. Hover over "Connectors."
3. Find Microsoft 365 in the list and toggle it on or off.

This control covers the whole connector in that chat. Individual Microsoft 365 tools are switched in a different place, under Tool permissions.